**Making a constraint hold when the end user asks otherwise**

An operator sometimes needs a rule, added late in a session, to outrank what the end user requests. Writing it in a `user` turn does get it followed by a model such as Claude Opus 5.6, but it then carries only end-user priority. Rewriting the top-level `system` field gives operator priority at the price of a prompt cache miss. The Claude Messages API offers an option with the priority and without the miss on supported models: the mid-conversation system message, an entry with `"role": "system"` added to `messages`.